Strict type checking might matter for just one Claude API call in an application, while the rest keep the defaults of the Anthropic C# SDK. For that case, write `var message = await client.WithOptions(options => options with { ResponseValidation = true }).Messages.Create(parameters);`. The response is checked upfront for being well-typed, and the original client isn't modified. If the check should cover the entire client, set the same `ResponseValidation` option during construction: `AnthropicClient client = new() { ResponseValidation = true };`.